Harvey, a legal AI platform powered by Claude, is described in its Claude Marketplace listing as "the operating system for legal and professional services." The listing says its users include global law firms and Fortune 500 enterprises, and it names four kinds of work they use Harvey for: contract analysis, due diligence, compliance, and litigation. These are the provider's claims about its own product.